Keeping the previous Sonnet model as an advisor was not an option after upgrading the main model to Claude Sonnet 5.5, released on September 28, 2026. Claude Sonnet 5 was rejected in that role. Two Opus models met the same result: Claude Opus 4.7 and Claude Opus 4.8. The rejection came from the advisor tool, which did not accept any of these three as advisors for Claude Sonnet 5.5.